Omar plans to tell his manager that no labeled documents reached Claude last month because his query returned nothing, and to treat any future hit as conclusive. Both inferences go too far.

He is reading `claude_file_text_extracted` activities in the Compliance API activity feed (`GET /v1/compliance/activities`), which record text being extracted from a user-added file that had a Microsoft Purview sensitivity label. The values in `purview_sensitivity_labels` come from unsigned text inside the file. They are a signal to alert on, not proof of how the file is classified. The reverse also fails: having no record does not mean a file has no label, because the labels of some files are not read. Omar can use these activities to trigger a review, and should word his report as "none detected".